**I expected something like a "remember" and a "recall" function in the tool list once memory was on. Is my Claude Managed Agents setup broken?**

Nothing is broken, because Managed Agents has no dedicated memory tools. A memory store (public beta) is a collection of small text files that persists across sessions, and each one you attach shows up in the session container as a directory at `/mnt/memory/<store-name>/`.

The agent handles that directory with its standard file tools: `bash`, `read`, `write`, `edit`, `glob` and `grep`. Remembering means writing or editing a file there, which needs `"read_write"` access, the default. Recalling means finding a file with `glob` or `grep` and opening it with `read`.